**An instant refusal on a cold prompt**

A beekeeping Q&A site on claude-sonnet-5-5 sees three refusals in testing. One arrived at once on a brand-new prompt and had no token. One followed a long cached hive-care manual. One cut off midway through an uncached answer. The developer wants a rule that explains all three.

Fallback credit (beta) fills `stop_details.fallback_credit_token` only if the refused request did at least one of two things: read tokens from the cache, or produced output that another model can continue. The cold prompt did neither, so the field was `null`. The request with the manual qualified through its cache read.

The cut-off answer qualified through its output, and that token is worth less. With only partial output behind it, the retry can pick up the text on a fallback model, but nothing is credited. Some refusal categories add further conditions.